**Q: I have a `/deploy` skill in Claude Code and thought skills only ran when I typed them. Could Claude really start it by itself?**

Yes, by default both you and Claude can invoke a skill, and Claude does so when it matches the task to the skill. The skill's frontmatter, the metadata block at the top of `SKILL.md`, controls this. To stop Claude from invoking a skill like `/deploy` on its own, set:

```yaml
disable-model-invocation: true
```

For the opposite case, where only Claude should be able to invoke the skill, set:

```yaml
user-invocable: false
```

The first option fits your `/deploy` skill, since you want it to run only when you invoke it.